A film festival's synopsis tool goes live on Azure next week. Its developer filled in Anthropic's access rule from portal screenshots and would like evidence that the values match what Azure really sends.

In Workload Identity Federation with Microsoft Entra ID, the check is to request a sample token from the platform's local token endpoint and decode its payload. A v2.0 token for a managed identity carries these claims:

```json
{
  "iss": "https://login.microsoftonline.com/<TENANT_ID>/v2.0",
  "sub": "9f8e7d6c-1a2b-3c4d-5e6f-...",
  "aud": "<APP_ID>",
  "oid": "9f8e7d6c-1a2b-3c4d-5e6f-...",
  "tid": "<TENANT_ID>",
  "azp": "<IDENTITY_CLIENT_ID>",
  "ver": "2.0",
  "exp": 1775527120
}
```

The developer confirms that `ver` is `"2.0"`, that `iss` names the right tenant, and that `sub` and `oid` are identical. These decoded values are what the federation rule for Claude API access has to match. If `ver` is `1.0`, the claim names and values differ from those shown, and that must be dealt with before continuing.